Reviewing a colleague's keyless Claude API setup for a brewery-tour booking bot, an engineer wants a checklist: who gets in, who they become, and what they may do for how long.

All three answers sit in the Workload Identity Federation rule (`fdrl_...`), the Claude Console resource that binds an identity-token issuer to a service account. Its parts line up with the checklist:

1. **Match** holds the conditions that an incoming JWT must satisfy, built from `subject_prefix`, `audience`, `claims` and `condition`.
2. **Target** is the service account (`svac_...`), the named non-human identity that the matched JWT maps to.
3. **Authorization** is the OAuth `scope` granted on the minted token, together with its `token_lifetime_seconds`.

The reviewer confirms that match describes only the booking bot, that target names the bot's service account, and that the scope and lifetime under authorization are the intended ones.